**Does every NPI check in Claude's NPI Registry connector hit the CMS API? I just want to know whether a number is well formed.**

Not every check does. The `npi_validate` tool in Claude's NPI Registry connector performs instant local validation and makes no API call. It checks two things about a National Provider Identifier (NPI): its format and its Luhn check digit. To retrieve the provider record behind the number from the Centers for Medicare & Medicaid Services (CMS) registry, the connector has a separate tool, `npi_lookup`. A prompt such as "Check if NPI 1234567893 is valid and what type of provider it belongs to" asks Claude for both validity and details about the provider.